"How finance teams use Claude Cowork" is an on-demand webinar from Anthropic. It shows how FP&A (financial planning and analysis) teams and controllership teams are using Claude Cowork in four areas of their work: forecasting, variance, close and consolidations. Anthropic's own finance team is among the teams covered. The featured speakers are Lisa To, Head of Finance Systems and Transformation Office at Anthropic, and Tim Ross, Finance AI Product Lead at Anthropic.